Finding the right conversation on the Model Context Protocol (MCP) Contributor Discord comes down to knowing who the topic concerns. SDK development is discussed in that SDK's `#<lang>-sdk-dev` channel. A working group meets in `#<name>-wg`, and an interest group in `#<name>-ig`. Projects outside those categories use channels like `#inspector-dev`. Anything that spans the whole project goes to `#general`.